**Q: Claude Mythos 5.2 gives us the answers we want, but users are waiting on the text. Any way to speed it up without switching models?**

Look at fast mode. It delivers faster output from Claude Mythos 5.2 in Messages API requests, so you can stay on the same model. The trade-off is cost: fast mode is billed at premium pricing, compared with the model's base rates of $8 per million input tokens and $40 per million output tokens. For context, Mythos 5.2, which is limited to verified organizations, has a comparative latency rating of Moderate. Real latency also varies with prompt length, output length and thinking effort, and effort defaults to `high` for this model on the Claude API.